Before choosing where to run a new tabletop-campaign assistant, its creator lists one must-have: a cheap model writes the sessions, and a smarter one occasionally corrects the plot's direction without a second hand-written call. Which platforms offer that?

This is Claude Platform's advisor tool, in which a faster executor model consults a higher-intelligence advisor model mid-generation. Three platforms offer it:

- the Claude API
- Claude Platform on AWS
- Claude Models on Google Cloud (Anthropic managed)

The status is beta on each one, and only select models are supported. Model lists differ between platforms: Claude Mythos Preview is listed on the Claude API alone, and Claude Platform on AWS lists no Mythos model. For Messages API requests, the creator adds a tool of type `advisor_20260301` to `tools` and sends the beta header `advisor-tool-2026-03-01`.